Halfway through a museum audio-guide project, a developer has the call to Claude working but is about to write her own parsing step to turn the reply into data for the exhibit screen.

No such step is needed with structured outputs, the Claude Platform feature that makes Claude's response follow a JSON schema sent with the request. When the Anthropic Python SDK method `client.messages.parse(...)` is called with an `output_format`, the parsed structured result is available on the `parsed_output` attribute of the returned response:

```python
from pydantic import BaseModel

client = Anthropic()


class Exhibit(BaseModel):
    title: str
    caption: str


response = client.messages.parse(
    model="claude-opus-5-6",
    max_tokens=1024,
    output_format=Exhibit,
    messages=[
        {
            "role": "user",
            "content": "Write a title and caption for a bronze ship's bell.",
        }
    ],
)

print(response.parsed_output)
```

The last line is the one she was missing: `response.parsed_output` holds the result shaped by the `Exhibit` Pydantic class.